**Do I have to poll to find out when a background job ends in the TypeScript Agent SDK? I assumed nothing gets pushed.**

No polling is needed. The TypeScript Agent SDK has a message type for exactly this: `SDKTaskNotificationMessage`, which has `type: "system"` and `subtype: "task_notification"`. It notifies your app when a background task completes, fails, or is stopped, and its `status` is `"completed"`, `"failed"` or `"stopped"` accordingly.

Background tasks here include Bash commands started with `run_in_background`, Monitor watches, and background subagents, so a single handler can cover all three kinds:

```typescript
if (message.type === "system" && message.subtype === "task_notification") {
  console.log(message.task_id, message.status, message.summary);
}
```